**Q: I'm new to TikTok advertising. Someone told me the TikTok Ads Optimizer plugin for Claude can help with the videos themselves and not just account numbers. Is that true?**

That is correct. TikTok Ads Optimizer - Automations.app, listed in the Claude marketplace, includes a skill called `tiktok-ads-creative-retention`. Its listing gives it three tasks: it reviews vertical TikTok ads, it interprets video retention, and it drafts variants that can be tested. Those variants cover the hook, the proof and the CTA (call to action). An advertiser who wants to understand a vertical ad's retention and get alternative hooks to test would turn to this skill, which is one of the plugin's 11 read-only agent skills.